**I already wrap my Claude calls in backoff logic. Should I build something similar for web searches that get throttled inside a Message Batch?**

There's no need. When the Message Batches API worker throttles a request's `web_search` calls, which it does per organization to protect your web-search rate limit, the batch itself retries the throttled request automatically. You don't have to write any code to handle this throttling. The only visible effect is that a very large batch built around web search might take longer to finish. This automatic retry applies to web-search throttling. Results that come back as `errored` are a separate matter: a server error can be retried directly, while an invalid request needs its body fixed before you send it again.